**Why do some interrupts take longer than others?**

Tool calls are the usual reason: when they are running, a Claude Managed Agents (beta) agent can need more time to apply a `user.interrupt`, although an in-progress model response stops right away. The session reports `running` throughout the delay. To see whether the interrupt has been applied, check its timestamp in the event history, here in Python:

```python
events = client.beta.sessions.events.list(session.id)
for event in events.data:
    print(f"[{event.type}] {event.processed_at}")
```

An unapplied interrupt has `None` (`null` in JSON) as its `processed_at`.